**Our code lives in Perforce, not git. Can a Claude Code self-hosted runner work with that?**

Yes, with limits. Write a `checkout` lifecycle hook, the script that replaces the runner's built-in clone and fetch, to materialize the files at `CLAUDE_RUNNER_CHECKOUT_PATH`. After the hook returns, the runner verifies that this path contains a `.git`. For a non-git source such as Perforce or an unpacked tarball, set this in the runner's environment to skip the check:

```bash
CLAUDE_RUNNER_SKIP_GIT_VERIFY=1
```

Git-based flows such as working-branch creation and pushing results still require a git checkout. To get outcomes out of a non-git tree, export them with a `post-session` hook. Claude Code self-hosted environments are in public beta on Team and Enterprise plans.